**Catching manifest and frontmatter errors in a Claude Code plugin**

Mistakes in `plugin.json` or in a skill's frontmatter can be found before a session ever loads the plugin. A failing check prints `✘ Validation failed` with the errors to correct, after which the check should be repeated. A clean one prints `✔ Validation passed` and the path of the manifest it examined. For a plugin in `./my-first-plugin`, the Claude Code command that performs this check is:

```bash
claude plugin validate ./my-first-plugin
```